**Q: Stock screening with Claude. Is "Find me good value stocks" enough?**

No, that's a weak prompt, because "good value" is left undefined. A stronger version spells out the screen:

```
Find companies with P/E below 15, positive free cash flow, and revenue growth above 5%
```

Here P/E is the price-to-earnings ratio, and each of the three conditions is something Claude can check against the data. Specific criteria like these ensure that Claude identifies companies matching your investment philosophy and your screening parameters. The precision matters particularly when you are building screens or identifying investment candidates, so swap in whichever metrics and thresholds reflect your own approach.